The Databricks Genie connector is offered by Databricks in Claude's connectors directory. It connects Claude to Databricks's Genie One MCP server, which answers questions across the Databricks workspace. Despite the similar name, it is separate from the Genie Agent Server connector. That other connector provides natural language to SQL translation for only one Genie Agent (formerly Genie Space) and is added as a custom connector.